`e.response` on an `anthropic.RateLimitError` is the HTTP response behind a rate-limited Claude API call in the Anthropic Python SDK. Its `headers` may include `retry-after`, the number of seconds to wait. Because the header can be absent, the lookup passes `"60"` as a fallback, and `int()` converts whichever value comes back into a number.

```python
try:
    response = client.messages.create(...)
except anthropic.RateLimitError as e:
    retry_after = int(e.response.headers.get("retry-after", "60"))
    print(f"Rate limited. Retry after {retry_after}s.")
```